**Two Windows corrections from April 16, 2026**

On Windows, Claude Code environment files once had no effect, whether they came from a SessionStart hook or from `CLAUDE_ENV_FILE`. Version 2.1.111 made both take effect on April 16, 2026. Path matching in permission rules was corrected at the same time: an uppercase and a lowercase drive letter on an otherwise identical path were treated as one location, and rules written with drive-letter paths were anchored at the root.